A worker that has lost contact with a self-hosted Claude Managed Agents server can leave a sandbox alive after its agent is paused. The same can happen when the sandbox's session is terminated, archived, or deleted, or when its work item was force-stopped, possibly by code in the sandbox. Check your running containers or pods for such leftovers, since the agent's `paused` status covers just what the server recorded about that agent's own sessions.